**Choosing whether a retrieved memory includes its content**

A caller fetching a memory (a text document in a memory store) from the Claude API on Amazon Bedrock can choose whether the response contains the document's `content`. The choice applies to any `memory` or `memory_version` in the response, and it is made in the query string of the beta Retrieve a Memory request:

```
GET /anthropic/v1/memory_stores/{memory_store_id}/memories/{memory_id}?view=full
```

The optional parameter responsible is `view`, typed as `BetaManagedAgentsMemoryView`. The value `full` includes the content, and `basic` leaves it `null`.